Each Friday a senior scientist reviews his group's experiment write-ups, and much of the time goes to spotting blank fields and simple mistakes before he can think about the science. He would like something to make a first pass for him.

Benchling's Notebook Check does that first pass. It is an AI assistant powered by Claude inside Benchling's R&D platform for biotech, and it automates the initial review of scientific documentation. It identifies errors and missing data before human reviewers see the material, so people still review, but after the automated check. Anthropic's case study on Benchling credits Notebook Check with improving data quality and experiment reproducibility. The case study reported that over 100 organizations used the feature to accelerate reviews while catching mistakes that might otherwise go unnoticed.